**The `schema_enforcement_failed` stop reason**

`schema_enforcement_failed` is a new stop reason, a value that reports why a response ended. It comes with Structured Outputs v2 on Claude Opus 5.6 and Claude Sonnet 5.6, and a response ends with it when the response can't match the developer's schema. Amazon Bedrock differs: as of Anthropic's Dec 21, 2026 changelog entry, a 400 error was returned there instead, an arrangement the entry described as holding "for now".